**Escalation path for a new-experience project that will not delete**

Disconnecting the computer from the thread in Claude, resolving the thread, or deleting the thread are the owner's three options when a thread connected to their computer blocks `DELETE /v1/compliance/apps/projects/{project_id}` in the new projects experience. After one of them, the Claude Compliance API call can go out again; before that, retries get an unchanged answer. An alternative in most cases is for the owner to delete the project in Claude, which may still leave some sessions. Failing both, send your Anthropic representative the `request-id` response header from the 409 "sessions attached to it that this API cannot delete".